**Side by side: a stop reason and an HTTP error in the Claude Messages API**

Developers often lump "the answer was cut short" together with "the call failed". The Claude Messages API reports them through separate channels.

| | Stop reason | Error |
| --- | --- | --- |
| Outcome of the request | Succeeded | Failed |
| Where to look | `stop_reason` in the response body | HTTP status code, 4xx or 5xx |
| What it describes | Why generation stopped normally | A failure to process the request |
| What comes back | A message | Error details |
| In the Anthropic Python SDK | `response.stop_reason` | `e.status_code` on `anthropic.APIStatusError` |

Truncation belongs in the left column. A response that runs into `max_tokens` is returned normally by `client.messages.create(...)`, so an `except` block never sees it. The test has to come after the call returns. A 429 (rate limit exceeded) or a 500 (server error) belongs in the right column and is handled in the exception branch.

```python
try:
    response = client.messages.create(
        model="claude-opus-5-6",
        max_tokens=1024,
        messages=[{"role": "user", "content": "Outline the history of the bicycle."}],
    )
    text = next((block.text for block in response.content if block.type == "text"), "")
    if response.stop_reason == "max_tokens":
        note = "[Response truncated due to max_tokens limit]"
        text = f"{text}\n\n{note}"
    print(text)

except anthropic.APIStatusError as e:
    match e.status_code:
        case 429:
            print("Rate limit exceeded")
        case 500:
            print("Server error")
```

Because a truncated response still contains a message, there is text to show, and the appended note tells the reader that it is incomplete and why. The stop reason `model_context_window_exceeded`, which means that the response filled the model's context window, can be treated the same way with the wording "[Response truncated due to context window limit]".